Administrators have two controls over sign-in lifetime when Claude Desktop on 3P reaches Amazon Bedrock through in-app AWS sign-in. Deleting someone's active session in the IAM Identity Center console makes that person sign in again early. How long everyone remains signed in across app restarts is set in IAM Identity Center, under **Settings** and then **Authentication**, by **AWS access portal session duration**.